**Skipping several releases at once**

A funeral-home chain runs an obituary-drafting assistant on self-hosted Claude Managed Agents 0.16.0. Its lone engineer wants to jump straight to 0.20.0 and has only prepared the changes labeled for 0.16.0, assuming the rest apply to other people.

The jump itself is fine, because the releases in between don't need to be installed. The release-specific changes, however, add up. A deployment on 0.16.0 makes the changes listed for 0.18.0, for 0.17.0 and for 0.16.0. A deployment on 0.17.0 makes the changes for 0.18.0 and 0.17.0.

So this engineer handles numeric memory-store `access` values (a 0.16.0 change), custom tool names starting with `ant__` (a 0.17.0 change) and the 50-event request limit (a 0.18.0 change), along with every other item for those three releases. The release number appears in the name of the archive used for the install.